**Q: Pinning worries me: if I lock the MCP tunnel images, won't I miss updates? Also, is alerting on errors alone enough?**

For MCP tunnels on Claude Platform, currently in research preview, pinning and updating are meant to happen together. Pin your images by SHA-256 digest, and also track new proxy releases so that the images stay updated. In practice you watch for a release and then move the pinned digest to it.

Errors alone are too narrow for alerting. Monitor the logs from the tunnel stack and raise alerts on three kinds of signal: warnings, errors and unusual traffic patterns.